**Timeline: When srt Evaluates Filesystem Entries**

Anthropic Sandbox Runtime (srt) examines its filesystem lists at several moments, and a folder's creation time decides which parts of srt know about it.

**At config validation.** `denyRead`, `denyWrite` and a `mode: "deny"` credential file reject a deny glob that ends in a separator. Such a glob could match no path, because the separator is compiled into the pattern. The working forms are `/data/*` or a pattern with a `**` segment, which matches at any depth.

**At `initialize()`.** On Linux, the violation monitor takes its lists here. On Windows, this is when srt looks at the disk to decide whether an entry with `*`, `?`, `[` or `]` is also the name of an existing path.

**When a command is wrapped for the sandbox.** macOS and Linux make that existence check now. On Linux, a `denyRead` whose path is missing at this moment hides nothing in that command, even if the entry is marked with `"literal": true`. The Linux function `wrapCommandWithSandboxLinux()` treats each path it receives as a name, the way bubblewrap does. A string in `allowOnly` that has glob characters and is not the name of a path under the existence rule is skipped. `getDefaultWritePaths()` and `expandWindowsFsPaths()`, by contrast, take the lists as configured.

**After a new folder appears.** On macOS and Linux it counts from the next command on. The Linux violation monitor, having taken its lists at `initialize()`, does not learn of it, although commands wrapped afterward account for it. On Windows the folder counts only from the next `initialize()`.